An invention disclosure that should go on to a prior-art search and attorney review is labeled PURSUE. One with a specific open item that needs more information is labeled INVESTIGATE, and one being turned down is labeled DECLINE, with a concrete reason given. These are the three bottom-line verdicts of `invention-intake`, the first-pass screening skill in the ip-legal plugin of Anthropic's claude-for-legal repository.